**Sharing reusable templates from an MCP server**

A server author may want to ship a system prompt or a set of few-shot examples that can be used again to shape how a language model is engaged. The Model Context Protocol (MCP) lets a server expose such templates, and clients fetch them by calling `prompts/get`. This server primitive is named prompts, and it is separate from tools (executable functions) and resources (data sources).